**Seeing everything a test drew, then clearing it**

Oleg inherited a Claude Code mod from a former teammate. One test keeps failing to locate a label, and he has no idea what the pane actually contains at that point. He also wants to clear the drawing before the test draws the pane for another app.

Two methods on the handle returned by `$.ui.mount`, which draws through the mod's `ui.render` hook in a `claude plugin test` run, fit these needs. `drawn()` returns the whole element tree as it was last drawn, whereas `find` returns only the first match. `unmount()` removes the drawing.

```typescript
// ui is the handle returned by await $.ui.mount(...)
await ui.press({ key: 'tab-two' })
const tree = await ui.drawn()
await ui.unmount()
```

After the press, `tree` holds the latest drawing, so Oleg can inspect it to see which elements are there before correcting his check.